A nightly Go job drafts travel briefings. Its author wrote a loop that calls Claude, executes a search tool, appends the output and calls again, though only the last answer matters to her.

The beta tool runner in the Claude Go SDK takes over that cycle. `client.Beta.Messages.NewToolRunner` accepts a slice of tools and an `anthropic.BetaToolRunnerParams` wrapping the message parameters. `RunToCompletion(ctx)` then returns the final message and an error. In this Claude Opus 5.6 example, `searchDocuments` is a tool made earlier with `toolrunner.NewBetaToolFromJSONSchema`.

```go
client := anthropic.NewClient()
ctx := context.Background()

runner := client.Beta.Messages.NewToolRunner(
	[]anthropic.BetaTool{searchDocuments},
	anthropic.BetaToolRunnerParams{
		BetaMessageNewParams: anthropic.BetaMessageNewParams{
			Model:     anthropic.ModelClaudeOpus5_6,
			MaxTokens: 1024,
			Messages: []anthropic.BetaMessageParam{
				anthropic.NewBetaUserMessage(anthropic.NewBetaTextBlock(
					"Search for information about the climate of San Francisco",
				)),
			},
		},
	},
)

finalMessage, err := runner.RunToCompletion(ctx)
if err != nil {
	log.Fatal(err)
}
fmt.Println(finalMessage)
```